**Q: After upgrading self-hosted Claude Managed Agents from 0.15.0 on Kubernetes, background processes that my agents start are gone a few minutes after the sandbox goes quiet. I thought sandboxes lasted half an hour?**

Thirty minutes was the old default. Releases after 0.15.0 shut down an idle sandbox after about 5 minutes, and any processes running inside it end with it.

If your agents leave processes running, restore the earlier behavior by setting `sandbox.idleTimeout` to `30m`:

```yaml
sandbox:
  idleTimeout: 30m
```

Add it to every sandbox values file (such as `cma-values.yaml`), not only one of them. A file without the setting leaves those sandboxes on the shorter timeout.